An unfinished review doesn't stop a file from expiring in the Amazon S3 bucket that you own for Enterprise Frontier Safeguards (EFS, in beta). Safety Case files and team responses expire once the configured number of days has passed, whether or not the review is done. Check with your Anthropic account team first if you plan a short period. The setup file holds that period as `ReviewExpiryDays` for CloudFormation or `review_expiry_days` for Terraform.